To see which MCP servers have been added to an organization, query GET `/v1/compliance/activities` in the Claude Compliance API and look for the activity that records such an addition. The server's display name appears in `mcp_server_name`, while its tagged ID appears in `mcp_server_id`. The activity's type value is `mcp_server_created`, and the object that carries it is `McpServerCreated`.